**Troubleshooting: streamed thinking summaries look stalled or missing**

These entries apply to Claude API requests that stream a summary of Claude's reasoning by sending `thinking` with `"type": "adaptive"` and `"display": "summarized"`.

*Nothing prints for a while, and then the summary appears.* Check the model. On Claude Opus 5.6 and Claude Sonnet 5.6 the summary is sent after the reasoning has ended, which means a pause comes before any of it can be printed. To give people status in that gap, use thinking titles.

*The summary shows up in big pieces with silences between them.* This is expected. Streamed thinking can come in large chunks separated by pauses, so uneven delivery alone does not indicate a fault in the loop that reads the events.

*The response has no thinking block at all.* The block is optional. With adaptive thinking Claude is free to skip thinking, and the first block in the stream is then text. Remove any logic that requires a `thinking` block before handling a `text` block.

*The message assembled for the next turn has no signature.* A thinking block carries a signature in addition to its summary, and the signature is the last part of the block to stream. Code that only collects the `thinking_delta` content, the events that hold the summary, does not capture it. When the conversation will continue, build the final message with the SDK's helper, which keeps the signature.